Course timetables for a university's registrar come from a Java job in which Claude queries room bookings. Large faculties produce output that stops partway down the list. The Java SDK's beta tool runner for the Claude API, which automates the tool-call loop, can retry such a turn with twice the token budget.

```java
long ceiling = 8192;

for (BetaMessage message : runner) {
    if (BetaStopReason.MAX_TOKENS.equals(message.stopReason().orElse(null))) {
        long current = runner.params().maxTokens();
        if (current >= ceiling) {
            break;
        }
        long doubled = Math.min(current * 2, ceiling);
        runner.setNextParams(runner.params().toBuilder()
            .maxTokens(doubled)
            .build());
    }
}
```

`setNextParams()` stops the runner from appending the truncated timetable, so the same conversation is resent with the larger limit. At the ceiling, 8192 in this example, the job breaks and accepts the truncated response. Keeping the change inside the `MAX_TOKENS` branch matters: normal turns are appended automatically, and the loop exits once no tool calls remain.